`maxTokens` in Java and PHP, `MaxTokens` in C# and Go, and `max_tokens` in the request body set the output limit that needs spare room on Claude Sonnet 5.6 when structured outputs or strict tool use is on. Estimate the output that you expect, count thinking as part of it, and allow about twice that amount. The reason is that a response can use more output tokens than it returns.